Every administrator whose authorization server accepts workload authorization grants (beta) from your self-hosted Claude Managed Agents deployment needs to be told when a new release changes grants. With three authorization servers, for example, the administrator of each one is informed. You find those changes ahead of the upgrade by reading the `CHANGELOG.md` of the release you're moving to.